A file written inside Anthropic's sandboxed container will not show up in a developer's local shell session, and the reverse is also true, because state is not shared between the two places. This situation arises when a Claude API request includes both the code execution tool, which uses the container, and the bash tool, which uses the local session run by the application. Prompting Claude to tell the environments apart is the recommended way to handle the split.